**Creating and starting the session tool runner: `tool_runner(...)` and `until_done()`**

`tool_runner` on `client.beta.sessions.events` builds the Claude Managed Agents session tool runner, and `until_done()` runs it. The client is `AsyncAnthropic`, the async client of the Anthropic Python SDK. The session ID is the first argument, `tools` lists the custom tool functions, and the call below passes `max_idle=None`.

```python
from anthropic import AsyncAnthropic

client = AsyncAnthropic()
runner = client.beta.sessions.events.tool_runner(session.id, tools=[run_tests], max_idle=None)
running = group.create_task(runner.until_done())  # group is an asyncio.TaskGroup
```

`run_tests` is a function decorated with `@beta_async_tool`.